A developer at a publishing house maintains two programs that upload manuscripts for Claude: a Java service and an old shell script that sends raw HTTP. After she upgrades the Java dependency, the two programs receive differently shaped responses, and she wants to know why.

The cause is version 2.59.0 (2026-08-27) of the Anthropic Java SDK. That release moved the beta Files and Skills services, `client.beta().files()` and `client.beta().skills()`, to the generally available (GA) shapes. They stopped sending the `files-api-2025-04-14` and `skills-2025-10-02` headers and returned the same shapes as `client.files()` and `client.skills()`, with `Beta`-prefixed model class names.

Raw HTTP requests that still sent those dated headers kept receiving the beta shapes. Her script sends `files-api-2025-04-14`, so it gets the older beta format, while her Java service on 2.59.0 gets the GA format.